**Glossary: terms behind terminal login on self-hosted Claude Managed Agents**

**Terminal login.** A single sign-on feature of a self-hosted Claude Managed Agents server. Developers authenticate with the organization's OpenID Connect (OIDC) identity provider and then use the `ant` CLI under their own identity. An administrator registers an application and adds it to the issuer entry. Each developer then logs in and points `ant` at the server.

**Issuer entry.** An item under `auth.issuers` in the server's settings file that describes one identity provider. This one includes the two terminal login fields:

```yaml
auth:
  issuers:
    - name: okta
      issuer_url: https://login.example.com/oauth2/default
      audiences: [api://cma-server]
      roles:
        - group: cma-admins
          role: admin
        - group: "eng-*"
          role: developer
      login_client_id: 0oa1b2c3d4e5f6g7h8i9
      login_scopes: [openid, cma-server.access]
```

These `roles` entries aren't safe with providers that sign tokens for all their customers under one issuer URL, such as Google and GitHub Actions.

**`audiences`.** The values that a token's `aud` claim can carry.

**`login_client_id`.** The field that adds the registered login application to the issuer entry. Restart the servers after adding it and `login_scopes`.

**`login_scopes`.** The scopes that the provider needs before it issues a token whose `aud` claim is one of the entry's `audiences`. In the entry above, the scopes have to yield a token for `api://cma-server`.

**Console on your server.** It signs people in through the application that was registered for terminal login. Registering that application doesn't finish the job, because console sign-in has its own remaining setup.